The Zoom Plugin is a Claude plugin for planning, building, and debugging Zoom integrations. It is partner-built and lives in the `partner-built/zoom-plugin` directory of Anthropic's knowledge-work-plugins repository on GitHub. According to its README, the plugin helps choose the right Zoom surface, shape implementations, debug failures, and route into the right Zoom references, without making the user read the whole doc tree first.